Container reuse, for the Claude API's code execution tool, means passing the container ID from an earlier response back in a new request so that Claude works in the same sandboxed container. The ID is the `id` of the top-level `container` object in the response. Without it, each request that uses the tool runs in a new container.